`user.interrupt` is the event that stops threads in a Claude Managed Agents (beta) session. With `session_thread_id` set, it targets that one thread. With the field omitted, it interrupts every non-archived thread in the session, the primary thread included. The Python SDK call for a single thread looks like this:

```python
client.beta.sessions.events.send(
    session.id,
    events=[{"type": "user.interrupt", "session_thread_id": thread.id}],
)
```